**One ngrok address, three Marketplace fields**

A single ngrok tunnel address is entered in three different forms when the Zoom plugin's Hello World Zoom App is registered. Written in full, as in the placeholder `https://abc123.ngrok.io`, it serves as the Home URL. Extended to `https://abc123.ngrok.io/auth`, it becomes the Redirect URL. Stripped of `https://` down to `abc123.ngrok.io`, it goes in the Domain Allow List. The quick start places all three fields in the Zoom Marketplace, on the app's Feature tab under Zoom App.